A paralegal at a small property firm spends her afternoons reading forty-page leases to pull out the handful of terms that her attorneys care about. She can write a little Python and wants a worked example of having a model condense these contracts.

The Claude Cookbook guide "Summarization with Claude" fits her need. Alexander Bricken wrote it, and it was published on August 7, 2024. It teaches how to summarize documents with Claude, meaning how to condense a large amount of text into a shorter form that keeps the key information. Its particular emphasis is legal documents, because they are often long, tedious to read and heavy with fine print and legal terminology. To follow it, she needs a Claude API key and the Python packages that the guide lists, including `anthropic` and `pypdf`.